Linking a Linux executable against the Zoom Video SDK involves `videosdk`, the GLib libraries (found as `glib-2.0` via PkgConfig), `pthread` and `Qt5Core Qt5Gui Qt5Network Qt5Qml Qt5Quick`, with C++17 and CMake 3.14 as the minimum. The rpath values and output folder are set as target properties:

```cmake
set_target_properties(${PROJECT_NAME} PROPERTIES
    BUILD_RPATH "${CMAKE_SOURCE_DIR}/lib/zoom_video_sdk"
    INSTALL_RPATH "${CMAKE_SOURCE_DIR}/lib/zoom_video_sdk"
    RUNTIME_OUTPUT_DIRECTORY ${CMAKE_SOURCE_DIR}/bin
)
```

These settings make up the CMakeLists.txt template in the `video-sdk/linux` skill of the Zoom plugin for Claude.